A hotel chain's developer runs a contract-review helper and a menu-translation script in the same Claude Platform workspace. Wanting extra safeguards on contract review alone, she points the two tools at different Claude models and hopes to cover just one model.

Enterprise Frontier Safeguards (EFS), in beta, can't be scoped that way. Once EFS is on for a workspace, it covers every request to every model in that workspace, so both tools would be included whichever model they call. The way to cover only part of the traffic is to use separate workspaces: she puts contract review in one workspace where EFS is turned on in the Claude Console, and leaves menu translation in another where it is off. The contract-review workspace has to be something other than the Default Workspace, which can't use EFS.